**Q: Users of my app paste links and also ask about this week's news. I was about to write my own scraper for Claude. Is there something built in?**

Yes, the Claude API offers web search and web fetch, and both are server-side tools. They are meant for information past Claude's training cutoff, such as news, current events and recent docs, and for the content of a specific URL. Claude issues a search query or a URL, Anthropic executes it, and the results come back with citations. That covers both of your cases: a query for the news questions and a URL for the pasted links. Because the tools run entirely on Anthropic infrastructure, you declare them in `tools` and Claude handles the rest.